**After applying the S3 Terraform for a customer-held Enterprise Frontier Safeguards bucket, which output values should I expect?**

The seven-role Amazon S3 Terraform setup file for Enterprise Frontier Safeguards (EFS) on Claude Platform declares eleven outputs. Four describe the storage and the file itself:

- `BucketName` is the bucket.
- `BucketRegion` is the region that holds both the bucket and the key.
- `KeyArn` identifies the KMS key used to encrypt the bucket.
- `TemplateVersion` reports which version of the file it is.

The remaining seven give the ARN of each IAM role: `IngestRoleArn`, `ReadRoleArn`, `MaintenanceRoleArn`, `MediaErasureRoleArn`, `VerifyRoleArn`, `TranscriptsRoleArn` and `ReviewRoleArn`.